**Standard Workflows in CLAUDE.md**

CLAUDE.md is the configuration file that Claude Code loads into every conversation to give Claude context about a project. Anthropic's guide "Using CLAUDE.md files: Customizing Claude Code for your codebase" (November 25, 2025) advises using it to define standard workflows for different types of tasks. The reasoning concerns rework. When Claude jumps straight into code changes without planning, the guide says, it might implement a solution that misses requirements, choose the wrong architectural approach, or break existing functionality.

A solid default workflow, in the guide's account, addresses four questions before any change is made:

1. Is this a question about current state that requires investigation first?
2. Does this need a detailed plan before implementation?
3. What additional information is missing?
4. How will effectiveness be tested?

Beyond this default, particular kinds of work can have their own procedures. The guide offers three possible pairings. Features might follow explore-plan-code-commit, a sequence whose name lists its four stages in order. Algorithmic work might use test-driven development, and UI changes might use visual iteration.

A team's process rules belong in the file as well. Anthropic recommends writing down testing requirements, the commit message format and any approval steps. Its stated reason is that when Claude knows the workflow upfront, it structures its work to match the team's actual process rather than guessing.